**Counting a body that names who pays**

Farid develops a platform whose Claude API requests declare which organization should be charged. Before measuring a request's size, his code copies the body and deletes that declaration, because he worries that a measurement might charge someone.

The copy is unnecessary. The `billing_policy` parameter declares which organization is billed when a body is sent to `/v1/messages`. The beta `POST /v1/messages/count_tokens` endpoint, which counts a Message's tokens without creating it, accepts `billing_policy` so that developers can count the exact body they will send. Apart from accepting it, the endpoint ignores the parameter.

Counting tokens bills nobody, so no user profile is required for the counting call. Farid can leave `billing_policy` in place for the count. It takes effect only when the body goes to `/v1/messages`.